# Decision Guide: The User's Own Calls or All Users' Calls

When a Zoom Phone app works with call history or recordings, the choice among Zoom's classic OAuth scopes turns on whose data it touches and what it does with that data. The answers below come from the classic scopes reference in the Zoom plugin for Claude (partner-built/zoom-plugin in anthropics/knowledge-work-plugins).

**If the app views the user's own call history,** look at `phone_call_log:read`. Its APIs are Get user's call history, Get user's call logs, Get call element, Get call history detail and Get call log details.

**If it views call history for all users,** look at `phone_call_log:read:admin`. That scope brings Get account's call history, Get account's call logs, Get call history, Get call history detail, Get call log details, Get call element and Get user's call logs.

**If it views the user's own call recordings,** the match is `phone_recording:read`, which is associated with Get user's recordings, Get recording by call ID, Download a phone recording and Download a phone recording transcript.

**If it views all users' recordings,** the match is `phone_recording:read:admin`. It has the same four APIs and adds Get call recordings and Get meeting recordings.

**If it changes or removes recordings,** choose between `phone_recording:write` for the user's own call recordings and `phone_recording:write:admin` for all users' call recordings. Both are associated with the same three APIs: Delete a call recording, Update Auto Delete Field and Update Recording Status. The two write scopes therefore differ in whose recordings they describe, not in their API lists.